Building a timeline of how attestations (people's recorded statements about security controls) changed on claude.ai's Security posture page cannot be done from a single snapshot. The Compliance API's Security posture results endpoint reports each result for the moment of the call and returns nothing about the past. The sequence of changes, with the time and the person behind each, comes from the Activity Feed. A tool that only needs today's results can use the endpoint instead.